**Does a migrating usage script need a new key?**

No new credential is needed when a script that calls Claude's legacy Usage and Cost API (`/v1/organizations/usage_report/messages`, `/v1/organizations/cost_report`) moves to the beta Usage and Cost Analytics API. The `anthropic-version` header stays as it is. Several names survive unchanged as well: the range parameters `starting_at` and `ending_at`, array parameters written with `[]`, the fields used for pagination, and the fields that hold tokens and cost. The headers gain one line, which has to go on every call: `anthropic-beta: analytics-usage-cost-2026-08-24`.